**A `503` while adding a credential to a Claude Tag Bundle**

Status `503` on a request to add a credential can mean that the Claude Tag API (beta, Claude Enterprise only) doesn't know whether the credential was stored in the Bundle. Repeat the identical request, which adds no duplicate. Should the repeat return `credential_already_exists` with status `409`, the credential it points to is usually the one that your first request added, and then nothing further is needed. The unconfirmed case is marked by `create_outcome_unknown` in `error.details.error_code`.